Features found in nearly every one of a professor's past exams deserve different treatment from features found in only a few. Subject weights, question style and hobby horses (topics the professor keeps testing) fall in the first, stable group. Policy essays, along with differences between open-book and closed-book exams or between take-home and in-class exams, fall in the second, variable group. This split is made during Step 3, cross-exam pattern analysis, of the exam-forecast skill in the law-student plugin of Anthropic's claude-for-legal repository.